A molecular biology technician has spent years planning how to clone genes, and he doubts that software could write a plan he would trust at the bench. His question is whether anyone has compared machine-made designs with those of experienced people without knowing which was which.

Anthropic's case study on Biomni reports such a comparison. Biomni is an AI agent for biomedical research, built by Stanford researchers and running on Claude, and one of its functions is designing detailed experimental procedures. According to the case study, cloning experiments designed by Biomni were validated in blind testing as equivalent to the work of an expert with 5+ years of experience. That finding concerns cloning experiment design specifically, and the claim is the one made in Anthropic's case study.